**Troubleshooting: SSH sessions in the Claude Desktop Code tab**

An SSH session runs Claude Code on a remote host while you work in the Code tab of Claude Desktop. Version 1.37937.0 (2026-08-25) addressed the problems below, so check the app version first.

*The connection fails, and the identity file is a public key.* This setup is common with 1Password. Version 1.37937.0 fixed connections that failed for this reason.

*The session asks for a password or one-time code while reconnecting.* This is expected. From v1.37937.0, a reconnect could prompt for either one when it was needed.

*You sent a message while the host was reconnecting.* The release made such messages arrive once the host was back.

*The network paused while Claude Code was being uploaded to the host.* Since that release, the upload rides out a brief pause.

*An idle session shows a "Lost connection" card.* Earlier versions could show this card falsely; v1.37937.0 stopped that.

*A reconnect says that output was lost.* After the fix, this report appeared only when the output truly could not be recovered.

*Local is greyed out in the environment menu with "Disabled by your organization".* This is a policy and not a fault. For third-party (3P) deployments, the same release added `disableDesktopLocalSessions` to Claude Code's `managed-settings.json`. The setting turns off Code sessions that run on the device itself, which leaves only remote environments such as SSH in the Code tab.